A two-person security team at a nonprofit built an asset list last spring, and it was stale by summer. They have no money for a new product and no hours for manual updates.

In "Seven security projects for defenders to start now" (December 2026), Anthropic's Michael Moore recommends having agents maintain the estate map, his term for a complete, current map of assets. Agents can reconcile data from cloud accounts, identity providers, endpoint detection and response (EDR), network scans, and code repositories, and add what is learned during investigations.

No complex system is needed. An agent can create the map and store it on existing infrastructure such as a cloud object store, a git repository, or a database. Moore says to keep a versioned backup outside core infrastructure. He also says to secure the map and limit who and what can read it, because it could show an attacker where to go next.